"no opening balance — net change only" is the heading Claude is told to put on a cash forecast when neither the owner nor a processor can supply the bank balance. Anthropic's cash-flow-snapshot skill, part of the small-business plugin, calls this the honest outcome. The situation arises with the one ledger that cannot give an opening balance, a read-only system with no bank or cash balances and reporting that goes back three financial years. It still yields receivables aging, payables, sales totals and standard payment terms. That ledger is MYOB.